`/ip-legal:ip-clause-review` is the command that runs the IP clause review skill of the ip-legal plugin in anthropics/claude-for-legal. Its argument is the agreement to review, given as a file path, a Google Drive link or pasted text. The command can also be run with no argument, in which case the skill tells Claude to ask for the agreement.

```
/ip-legal:ip-clause-review ~/Documents/vendor-sow.pdf
/ip-legal:ip-clause-review https://docs.google.com/document/d/...
/ip-legal:ip-clause-review
```